**Q: I'm about to write to support about a Claude Tag API call that keeps failing. What should I put in the message so they can identify it?**

Include the `request_id`, which you'll find in the body of the response to the failed request.

Before you write, check whether that same body holds `error.details.error_code`. The Claude Tag API (a beta for Claude Enterprise organizations only) follows the standard Claude API error shape, and it can include that code where one HTTP status has several causes. A code such as `domain_limit_exceeded` or `credential_read_only` points to a specific fix. When the response has no code, troubleshoot by the HTTP status, and quote the `request_id` if you still need help.